Kwame, a backend engineer making his first contribution to the Claude Cookbooks, has edited several notebooks and would like to find mistakes on his own machine before anyone reviews them. He has already set up the project with uv, the recommended package manager.

For local testing, the contributing guide of the anthropics/claude-cookbooks repository gives a validation suite of two commands:

```bash
# Check all notebooks
uv run python scripts/validate_notebooks.py

# Run pre-commit on all files
uv run pre-commit run --all-files
```

The first command runs the repository's validation script across all notebooks. The second runs pre-commit on all files. In this repository the pre-commit hooks format code with ruff, a Python linter and formatter, and validate notebook structure. Those hooks also run automatically before each commit, so Kwame can run the suite, fix what it reports, and then commit.